**Asking about project files without pasting them**

An operations manager wants to ask quick questions about the shift rosters in his Cowork project's folder. So far he has been copying their contents into a chat.

Since his organization deploys Claude Desktop with its own model provider, a chat in a Cowork project can read the files in the project's folders, and the copying is unnecessary. To check an answer, he selects a file that Claude read, and it opens beside the chat.

Some of his questions reach beyond the folder, such as comparing a roster with a public holiday calendar online. If his organization has turned on the project coordinator, Claude can also search the web, open web pages and use the organization's connectors in the project's own chat, under the same settings as in a task.